Someone using Claude as an individual who wants to ask about drug targets and their disease associations with Open Targets Platform data starts in Settings > Connectors. There the user locates the entry named "Open Targets" and presses "Connect". That short sequence is the setup for the Open Targets connector for individual Claude users.